TypeScript and C# projects get their client for Claude in Amazon Bedrock (`bedrock-mantle`) from a package dedicated to Bedrock. The top of a source file shows which one is in use. In TypeScript:

```typescript
import { AnthropicBedrockMantle } from "@anthropic-ai/bedrock-sdk";
```

In C#:

```csharp
using Anthropic.Bedrock;
using Anthropic.Models.Messages;
```

For those lines to work, the packages must be present. Run `npm install @anthropic-ai/bedrock-sdk` in the TypeScript project, and run `dotnet add package Anthropic.Bedrock` in the C# one.